`latest_version_id` is a read-only String on each skill returned by `anthropic_beta_skills`, a data source in the Anthropic Terraform provider (public beta). It holds the ID of the newest Skill Version, which is the version that `latest` references resolve to. The attribute is always set, because a Skill holds at least one version.

```hcl
data "anthropic_beta_skills" "all" {}

output "latest_versions" {
  value = [for s in data.anthropic_beta_skills.all.items : s.latest_version_id]
}
```